**`stats.active_seconds` versus the `usage` field of the same name**

`stats.active_seconds` belongs to the timing-statistics object of a Claude Managed Agents session, and it adds up the time of each thread. A second field, `usage.active_seconds`, shares the name but measures something else: the time during which at least one thread was running. When threads run concurrently, the `usage` value counts their overlap once, while the `stats` value includes each thread's share. Code that reads `active_seconds` should be explicit about which parent object it means.